**Q: `echo $event->content` doesn't give me the reply text on Claude Managed Agents messages. Isn't that field a string in the PHP SDK?**

It's an array. An `agent.message` event carries its content as a list of content blocks in `$event->content`, and each block has a `type`. Walk the array and print `$block->text` only for blocks whose type is `text`:

```php
foreach ($stream as $event) {
    match ($event->type) {
        'agent.message' => array_walk(
            $event->content,
            static fn($block) => $block->type === 'text' ? print($block->text) : null,
        ),
        default => null,
    };
}
```

Here `$stream` is the live event stream from `$client->beta->sessions->events->streamStream()`. The type check skips any block that isn't text, and the `default` arm passes over other event types.